**Q: We use language models for our business analysis, and I'm curious how Third Bridge's expert insights are supposed to get into the model in the first place. What does the company say about the mechanism?**

Third Bridge, whose plugin is listed in the Claude marketplace, attributes this to its MCP, the company's term for the piece that directs models to its data. According to Third Bridge, the MCP "systematically and securely instructs Large Language Models (LLMs) to query insights from our database into their systems." So the model is told to query the Third Bridge database, and the insights come into its system that way. The company also claims two benefits from this arrangement: streamlined workflows and improved output.